# Comparison: who writes the logic and who runs it

Two betas from October 2026 both reduce orchestration code, and they divide the labor between developer and platform differently.

| | SDK toolset classes | Dynamic workflows |
|---|---|---|
| Released | October 7, 2026 | October 9, 2026 |
| Product | Python SDK 1.12.0, TypeScript SDK 0.132.0 | Claude Managed Agents |
| Author of the logic | The developer | The agent |
| Runner | The SDK runs the tool loop | The server runs the workflow |

**SDK toolset classes** cover the browser use tool and the computer use tool. A developer subclasses one and writes a method for each tool against their own browser or desktop automation. Besides the tool loop, the SDK runs the URL and file policies set for the browser and the developer's approval callback. This fits a team that already owns the automation layer and wants Claude to drive it.

**Dynamic workflows** fit jobs with many pieces, such as reviewing hundreds of documents. The agent writes a workflow, meaning a program that runs many agents in phases and merges what they produce, and each background execution is called a workflow run. Requests carry the `managed-agents-2026-04-01` beta header, and the agent's `multiagent` field takes this value:

```json
{"type": "multiagent_20261001", "workflows": {"type": "enabled"}}
```

The developer steers by describing in the system prompt when a run should start, then watches the session's event stream for `workflow_run.*` events.

**A related AWS change.** Teams weighing Claude Managed Agents on AWS have one more date to note: its scheduled deployments became available on Claude Platform on AWS on October 14, 2026.